`agent-runtime` is an ephemeral Git branch in Anthropic's archived riv2025-long-horizon-coding-agent-demo repository, where an autonomous agent builds web applications from GitHub issues. The branch exists purely as the output target for the current build. The following command deletes it both locally and on the remote:

```bash
make reset
```

The onboarding guide therefore warns against putting anything you care about on `agent-runtime`.